**Is there an official way to call the Claude API from Rust? Last I checked I had to hand-roll HTTP requests.**

There is now. Anthropic launched its Rust SDK in public beta on December 16, 2026. It gives you typed requests and responses, streaming, structured outputs, retries, pagination, and OpenTelemetry tracing. The crate is on crates.io, and you add it to a project with:

```bash
cargo add anthropic
```

Keep the versioning policy in mind when you upgrade: until the Rust SDK reaches version 1.0, minor releases can include breaking changes. Test your code against each new minor version before you move to it.